# Troubleshooting: Claude Code denied an `rm` while you were away

**Symptom.** You left a terminal session running in `auto` or `bypassPermissions` mode. On return, you find that a critical-path removal (a deletion Claude Code treats as dangerous, such as `rm -rf ~`) was denied although you never answered. Later ones may have been denied with no prompt at all.

**Cause of the first denial.** From Claude Code v2.1.281, the terminal prompt for such a removal in these two modes can display a two-minute countdown. When it reaches zero without an answer, Claude Code denies the command and tells Claude what to do instead, which lets an unattended session carry on.

**Cause of the denials without prompts.** Once three of these prompts have expired unanswered in one session, Claude Code no longer shows them. It denies at once the removals it would have asked about.

**Fixes.**

- Send a new message, which resets the count of expired prompts.
- When a prompt is open and you need more time, press any key. The countdown stops and the prompt waits for you.
- If the deletion is still needed, read the whole denied command and run it in your own shell.
- To change the behavior, start Claude Code with this variable:

```bash
export CLAUDE_CODE_DISABLE_DANGEROUS_RM_TIMEOUT=1
claude
```

In `bypassPermissions` mode the terminal prompt then has no time limit, and the VS Code chat panel asks you. In `auto` mode the effect differs: the classifier model decides, in the terminal, the VS Code chat panel, `-p` runs and Agent SDK sessions. The variable belongs in the environment that starts Claude Code, not in a Claude Code settings file.